The vendor-ai-review skill in Anthropic's claude-for-legal repository reports its comparison of a vendor contract with the team's playbook in one fixed block per term: the term name, a severity rating and four fields.

```
**[Term name]**
🟢 / 🟡 / 🟠 / 🔴
**Vendor says:** [summary of what the contract actually says]
**Our position:** [from `~/.claude/plugins/config/claude-for-legal/ai-governance-legal/CLAUDE.md`]
**Gap:** [specific delta — or "Aligned"]
**Proposed fix:** [specific redline language, or "escalate — outside fallback"]
```

The playbook is the set of team positions kept in that CLAUDE.md file.